Tightening access ought to count as taking something away, reasons a developer at a property management firm. Her Claude organization is known to refuse additions to Claude's Slack configuration, so she expects a new entry that blocks a domain to pass. It is refused.

For organizations with restricted changes, the Claude Tag API (beta, Claude Enterprise only) classifies requests to a Claude Tag Bundle by type. Adding or updating a credential or domain entry always counts as a request that adds, even when it narrows or blocks access. Replacing repositories or plugins is judged by whether the new list adds something or only removes.

Mixed replacements get no partial result: a request that both adds and removes is refused whole. If she wants to drop a plugin, the `plugin_ids` list she sends must add nothing, and whether that removal is allowed depends on her organization's restriction.